**The workspace trust dialog and the home directory (Claude Code Remote Control)**

The workspace trust dialog in Claude Code never saves trust for the home directory, for security. Accepting it there can't clear a `Workspace not trusted` error from `claude rc`, which starts Remote Control server mode. Since v2.1.214 the message says so:

```text
Error: Workspace not trusted. /Users/you is your home directory, and for security home-directory trust is never saved, so running `claude` here first won't help. Run `claude rc` from a project directory instead (run `claude` there once to accept the trust dialog).
```

Change to a project directory and start Remote Control there.